Does adding persistent, cross-session memory to a Claude agent come with HIPAA eligibility? It does not. That memory is supplied by memory stores, a beta part of Claude Managed Agents, and no Managed Agents sub-feature is eligible for HIPAA. Because the ineligibility spans every sub-feature, memory stores get no separate treatment and share the "Not eligible" status with the rest of Managed Agents.